# Is it a bug? Reading an MCP App's behavior while it's a custom connector in Claude

An MCP App is the interface that an MCP server shows inside Claude through its views. When you test one by adding the server as a custom connector (by URL, before it's in the Connectors directory), several things look different from what directory users get. Use these cases to decide how to read each observation.

**You see an Unverified mark.** With your app open, Claude can label the connector **Unverified** in the conversation, in the side panel, and in full screen. It says only that Anthropic hasn't verified the connector and doesn't point to a fault in your server. People who install from a directory listing don't see the mark.

**The camera isn't available in a view.** A custom connector's views can lose some device features, the camera among them. Plan your test session around that loss.

**An embedded website doesn't load at first.** Where embedded sites are available for custom connectors, a website inside your MCP App loads during testing only once you allow it. Seeing it load in your test doesn't settle the matter for users. After publication it loads only when two conditions hold: the listing is Verified, and the listing allows the website's origin.

**Your entry point appears.** An MCP App entry point that is visible while you test stays hidden for people who install a Community listing, so don't count on it for those users.

The first two cases belong to the testing period. The last two depend on whether the published listing is Verified or Community.